Suppose your change should merge into `develop`, which is another base branch than the usual one. On GitHub, push your branch, create the pull request by hand, and then type `/ship` in Claude Code. If the repository lives on Azure DevOps, Bitbucket, or GitLab, you state the base in the command instead, as in `/ship origin/develop`, and you repeat it on every run of `/ship`.